**Prompt tuning inside a tool's description**

Teams sometimes tune tool descriptions the way they tune prompts, adding a hint here or shortening a sentence there. In a live Claude Fable 5.1 conversation on the Claude API, doing so to just one tool makes all thinking blocks produced up to that point invalid. The cause is the preserved-thinking prefix check, which verifies that content before a `thinking` block has not changed and which counts a tool's description, along with its name and `input_schema`, as part of the definition it compares.